**Live artifacts in the Claude Desktop migration to Claude Enterprise**

Live artifacts, which are interactive pages, are among the items that don't migrate when Claude Desktop moves from a cloud provider to Claude Enterprise. The **Artifacts** page in Claude Enterprise doesn't list them. Their files are not lost: they remain on the user's computer, by default in the `~/Claude/` folder.